**"Runtime behavior is the contract"**

"Runtime behavior is the contract" is a compatibility rule in CLAUDE.md, the contributor guide of Anthropic's anthropic-sdk-rust repository. It classes a runtime change that users could depend on as breaking, even when every signature stays the same and no check sees the change. Two related requirements follow it. While a new feature is switched off, the requests, responses and errors match what they were before the feature existed. New implicit behavior must ship with a way to turn it off.